A tag value such as `Sales & Support` needs different handling depending on how the Claude Platform report is requested. Passed through the SDK or the `ant` CLI, it stays as typed, since those tools encode project tag keys and values for the Usage and Cost Analytics API. Typed into a URL by hand, its spaces and `&` must be URL-encoded, as must a `+` or other special character in a value and a `+` or `=` in a key. For cURL to send the square brackets unchanged, it needs `-g`. Project tag reporting is in beta under `analytics-usage-cost-2026-08-24`.